**Q: Can I sign off on each change in `/claude-api hillclimb` before it runs the eval? And what happens if I say no?**

Yes, that's what `approve_each_round` controls. The `/claude-api hillclimb` loop improves a Claude-powered app by making a change, rerunning a fixed eval and repeating. With `approve_each_round` set, each round shows you the diff plus a one-line rationale, then waits for your yes before running the eval.

A no isn't dropped from the history. It counts as a reverted round, and the reason you gave is recorded in `change.md`, so the record shows both what was proposed and why you turned it down.